Mentioning a bundled script in an Agent Skill does not by itself say what Claude should do with the file. When the goal is the script's result, the instruction can read "Run `analyze_form.py` to extract fields." That option is the usual one, and its reliability and efficiency make it the preferred choice for most utility scripts. When complex logic has to be consulted, the instruction can read "See `analyze_form.py` for the field extraction algorithm." Authors should always make this run-versus-read-as-reference choice clear.